A process engineer wants last week's furnace readings in the morning report. The vendor's documentation shows a web interface for the data store, yet nothing outside the plant network can reach it. The known-systems reference in the Claude for Manufacturing plugin describes this as typical of historian and SCADA systems. It lists AVEVA/OSIsoft PI, Ignition, Wonderware and Kepware, and says they are usually on-prem and firewalled.

On the plugin's access ladder, a numbered set of tiers for reaching a system, AVEVA/OSIsoft PI is rated "3 in theory, 7 in practice". The PI Web API exists, but the historian is usually firewalled with no external route. Ignition is rated Tier 3 or 4, because it can be reached through a web API or by direct SQL against its database. The actual tier depends on the plant's own deployment, license and network posture.